**Q: Can a `UserPromptExpansion` hook in Claude Code actually stop a command, or is it only for watching?**

It can do more than watch: it can block the expansion or add context. Three fields control this.

- `decision`: `"block"` prevents the user-typed command from expanding into a prompt. Omit the field to let the command proceed.
- `reason`: text shown to the user when `decision` is `"block"`.
- `additionalContext`: a string added to Claude's context alongside the expanded prompt.

A script can also block by exiting with code 2. In that case its stderr text is routed the same way as `reason`, so the user reads it in the block message.